The Infor plugin on the Claude marketplace, by its listing's account, lets Claude follow the knock-on effects of a problem inside Infor M3. When a purchasing or production issue arises, Claude can trace how it affects customer orders and other dependent orders. After tracing the impact, Claude can then take corrective action in the system itself.